**Prompts in the Model Context Protocol**

The Model Context Protocol (MCP) lets a server define prompts. A prompt is a pre-written, high-quality set of instructions, in effect a carefully crafted template, that an MCP client application can use in place of text it would otherwise write from scratch.

Consider a person who wants Claude to reformat a document. They could type "Convert report.pdf to markdown", and that one-line request works fine. A longer prompt that has been thoroughly tested, that covers edge cases and that spells out the formatting instructions will probably produce a much better result. Such a prompt might cast Claude as a document conversion specialist and describe the expected output in detail.

MCP prompts move the writing of that longer text from the user to the server developer. The developer spends the time crafting and testing the prompt, then makes it available to anyone who uses the server. Users get the improved results without becoming prompt engineering experts themselves.

Four benefits follow from keeping prompts on the server:

- **Quality control.** The server's authors can test and refine a prompt before any user sees it.
- **Consistency.** Every user receives the same high-quality prompt, so nobody has to improvise.
- **Specialization.** A prompt can be tailored to the server's specific domain and capabilities.
- **Reusability.** Multiple client applications can use the same well-crafted prompt.